**Q: A teammate mentioned `claude-fable-5-2` and `claude-mythos-5-2`. I've never heard of them and figured they were typos. Does the Anthropic C# SDK actually know these models?**

They are real model names. The Anthropic C# SDK added both `claude-fable-5-2` and `claude-mythos-5-2` in version 13.7.0, released on 2026-11-09.

That version carried some administrative additions as well. The usage and cost reports gained filtering and grouping by parent organization. A new webhook event, `user_profile.program_status_updated`, was added, and organization webhook endpoints accept it. If your installed package is 13.6.0 or earlier, it was released before any of these additions, so upgrade to 13.7.0 or later to get them.